A skill that Tomasz wrote never shows up, one of his hooks stays silent, and a value he changed in his configuration seems to have no effect. He has been deleting files one at a time to find the culprit.

The `/status` command in Claude Code is the quicker check. Version 2.1.327 (November 17, 2026) added a list there covering:

- broken agent, skill, command and output style files
- keybinding errors
- an unavailable sandbox
- ignored permission settings
- hook matchers that never match

For the setting that won't take hold, the same release added a note in `/config` when other settings override a row. Tomasz can confirm he has 2.1.327 or later with `claude --version`, run `/status` for the skill and hook, then open `/config` and look for the override note.